**Combining `autoUpdatesChannel` and `minimumVersion`**

`autoUpdatesChannel` picks the release channel that Claude Code's updates follow, and `minimumVersion` sets the lowest version those updates may install. The two keys work together in `settings.json`:

```json
{
  "autoUpdatesChannel": "stable",
  "minimumVersion": "2.1.323"
}
```

With this configuration, Claude Code follows the stable channel and refuses to install any version below 2.1.323. The floor covers background auto-updates and `claude update` only, and it does not block an older version from starting.